A Claude Code mod can fail validation and load anyway, since not every failure blocks loading. For that reason an administrator should withhold approval from any mod (a plugin whose code runs inside Claude Code) that fails the check. A thorough review also covers all of the output: from Claude Code v2.1.323, long lists wrap onto further lines under a repeated `hooks:` or `calls:` label, and each of those lines needs reading. Use that version or a later one when running the check, which is `claude plugin validate` on the plugin's directory.